FERPA (for a school or school-acting service provider), NY Ed Law 2-d, IL SOPPA, CA SOPIPA + AB 1584, and COPPA where K-12 data under 13 is involved make up the education overlay. COPPA also appears for US operators of services directed to children under 13 or with actual knowledge, beside CA AADC and state age-appropriate design codes, ESRB and PEGI age ratings, addictive-design scrutiny (NY Safe for Kids Act, CA SB 976, analogs) and FTC endorsement guides for kid-directed influencers, in the children/minors overlay. Both are sector lists in the launch-review skill of Anthropic's product-legal plugin (claude-for-legal repository).